For a weekend prototype of a houseplant-care chatbot, a hobbyist has the quickstart stack of self-hosted Claude Managed Agents running. He's about to guess a port and paste in his Claude API key. Neither is right. The quickstart server's base URL is `http://127.0.0.1:8400`, and it takes a server API key, stored as `CMA_SERVER__API_KEY` in the `.env` file. From the directory holding that file, he runs:

```bash
export ANTHROPIC_BASE_URL=http://127.0.0.1:8400
export ANTHROPIC_API_KEY=$(grep '^CMA_SERVER__API_KEY=' .env | cut -d= -f2)
```

The SDK and the `ant` CLI now reach his server from this terminal. He keeps `docker compose` and Claude Code out of it, since they read these variables too. Should the chatbot later move to Kubernetes, he'll set the same two variables, and the port-forward to the server has to keep running while he works.